A hotel group opens a new property next month. Its systems lead wants to script the Zoom Phone setup for the location itself, the shared phones in the lobby, and the conference rooms. She needs one permission whose list includes all three.

In the Zoom plugin's classic OAuth scopes reference (anthropics/knowledge-work-plugins), that scope is `phone:write:admin`. For the location it lists "Create a phone site", "Update phone site details", "Delete a phone site", "Update the site setting" and "Delete a site setting". For common areas it lists "Add a common area", "Update common area", "Delete a common area", "Update common area pin code" and "Generate activation codes for common areas". For Zoom Rooms it lists "Update a Zoom Room under Zoom Phone license" and "Assign calling plans to a Zoom Room". The scope's description is "View and manage all users' phone information".